# Questions and Answers: Claude Managed Agents Sessions on Amazon Bedrock

These answers apply to the beta Claude Managed Agents API for Amazon Bedrock.

**Can a Create Session request fail because of the sandbox?**
It can in a session with no S3 resource and no S3 skills folder. There, a request that includes `initial_events`, the events sent right after creation, can wait for the session's sandbox and fail if it does not start.

**What do `session.error` events report when a session has an `s3_mount` or `s3_object` resource?**
They report a mount or copy that failed, or a `working_directory` that cannot be created. Other causes can be reported as well.

**Which agent settings can change during a session?**
Only `tools` and `mcp_servers`, through `BetaManagedAgentsBedrockSessionAgentUpdate`. The array that is sent replaces the old value in full. Keeping existing entries means a GET of the session, an edit to the array and a POST back.

**Why does a listed session show so few token counts?**
`BetaManagedAgentsBedrockSessionListItemUsage`, the cumulative usage object in the list of sessions, holds the input and output token counts only. The other counts are read by retrieving the session.

**Where are the agents that a coordinator may spawn?**
They are in the session's resolved multiagent configuration, a `BetaManagedAgentsBedrockSessionMultiagentCoordinator` object with `type: "coordinator"`. Its `agents` field is an array of `BetaManagedAgentsBedrockSessionRosterEntry`, holding the full agent definitions the coordinator may spawn as session threads.

**Which values does `BetaManagedAgentsBedrockDeltaType` allow?**
It allows two: `"agent.thinking"` and `"agent.message"`.